# Decision guide: which Claude for M365 signal answers an audit question

The guide assumes a custom OpenTelemetry collector receiving traces from Claude for Excel, PowerPoint, Word, and Outlook, available to Claude Enterprise organizations and to direct-provider deployments on Amazon Bedrock, Google Cloud Vertex AI, Microsoft Foundry, or an LLM gateway. Tool calls are recorded on `agent.tool_execution` spans, where `tool.accept_decision` says whether approval was required at the start.

**To list every script Claude ran,** select spans whose `tool_name` is `execute_office_js`. Selecting `auto_accept` by itself drops all scripts run in "Ask before edits" and "Accept all edits" mode.

**To judge whether a `deferred` call could have shown an approval card,** check which tool it was. `store_blob` and Outlook's `present_draft_email` and `present_draft_event` never ask. `set_appointment_recurrence` and `update_writing_style` ask before writing. `execute_office_js` may finish with no card at all, since it asks only on reaching a step that needs approval, for instance a document change in "Ask before edits" mode or a mailbox search not yet allowed.

**To explain a prompt seen in "Skip all permissions" mode,** look for the exceptions that survive it. A script can stop before an unallowed mailbox search or a step the add-in considers a security risk, and the two Outlook tools for recurrence and writing style can ask before they write.

**To count Excel cell-edit collisions or Word document edits,** the add-in's own counters cannot be used, because they do not reach custom collectors and are absent from spans. The one counter that does arrive is `office_agent.token.usage`, an event on the `agent.stream` spans of completed model calls.